**Account team or alternative evidence: choosing the next step**

How widely flagged message reads fail in the Safety Cases API decides where you escalate. When errors persist on all reads, contact your Anthropic account team. When one message remains out of reach, investigate it by other means, such as a Transcript or your own logs. Before either step, compare your requests with the limits on message reads and retry later, since a failure on only some reads may pass. This approach applies to 404 errors.